A data analyst named Ruth, new to the terminal, updates Claude Code and notices an unfamiliar symbol of four dots at the start of some lines in the conversation. She suspects a broken font and considers reinstalling her terminal.

Nothing is broken. Claude Code 2.1.337 (December 4, 2026) changed most warnings, errors and notices in the conversation to begin with a ∷ mark. The purpose was to make those messages easier to tell apart from Claude's replies. When Ruth scrolls back through a long session, a line that opens with ∷ is a warning, an error or a notice rather than part of an answer.

The change covered most such messages, not all of them. An unmarked line can still be a warning or an error, so the absence of ∷ does not prove that the text is one of Claude's replies.